Fast mode for Claude runs the same model with a faster inference configuration, giving up to 2.5x higher output tokens per second at premium pricing when a request sets `speed: "fast"`. Two kinds of traffic are closed to it. Work submitted through the Batch API cannot use fast mode, and neither can traffic under a Priority Tier commitment. If a workload depends on either one, fast mode should be dropped from its design.